**Highlighting the bad row in an admin panel**

An admin panel for a market research product lets staff edit the sites an agent may visit, and its developer wants to highlight whichever row fails on save. Claude Managed Agents (beta header `managed-agents-2026-04-01`) supplies the position. It validates `web_search` and `web_fetch` settings when an agent is created or updated, and when a session create or update supplies `tools`. Format and limit violations return a 400 `invalid_request_error`.

For a badly formatted domain, the message names the list and the zero-based position:

```
allowed_domains.0: IP addresses are not supported; provide a plain hostname like "example.com"
```

Here `allowed_domains` is the list of hosts the tool may reach, and `0` means its first entry. The panel can mark that row and display the explanation beside it.